A bakery chain's developer wants to color-code Claude's standing guidance for a store's Slack channel: head-office wording in blue, regional in green, the store's own in black. He cuts the combined text at blank lines and pairs the pieces with the list of contributors, and the colors come out wrong.

In the Claude Tag API (beta, Claude Enterprise organizations only), the source for `instructions` lists every level that contributes text, broadest first. It reveals the order but doesn't mark where a level's text ends, and it is empty when no level contributes.

To get each piece, he reads stored values, with `include_inherited` left at its default of `false`: once for the channel and once for the workspace. In those reads the list can name only the channel or workspace itself. The text in the organization's Slack defaults has to be looked up in claude.ai.